# Anatomy of a Claude Tag Bundle Domain Object

Three kinds of information sit in a domain entry returned by the Claude Tag API (beta, for Claude Enterprise organizations only): what the caller sent, what identifies the entry, and what describes its state. A domain entry is a rule in a Bundle that allows or blocks requests. The API reference and error messages use the name Bundle Domain for it.

**What the caller sent.** Creating an entry takes two required objects, `match` and `action`, posted with an Enterprise Admin API key and the Claude Tag API headers:

```http
POST https://api.anthropic.com/v1/organizations/claude_tag/bundles/{bundle_id}/domains

{"match": {"hosts": ["status.example.com"]}, "action": {"type": "block"}}
```

The response is the new entry, and it carries both objects back. An `action` of `{"type": "allow"}` would have produced an allow entry instead.

**What identifies it.** `type` is the constant string `bundle_domain`. `id` begins with the prefix `apr_`. `bundle_id` names the Bundle that holds the entry.

**What describes its state.** `created_at` records when the entry was added and `updated_at` records its latest change, both as RFC 3339 timestamps. The boolean `read_only` is `true` on a read-only entry.

One response field is nested inside `match` even though the API gives callers no way to set it. `match.condition` is a string with an additional condition on the request, written in Common Expression Language (CEL). An entry without a condition shows `null`, which the SDKs represent as `None` in Python and Rust, `nil` in Ruby, `Optional.empty()` in Java and `""` in Go.

Raw JSON uses the names above, while some SDKs respell them. Java and PHP read `readOnly`, C# and Go read `ReadOnly`, and Rust reaches the condition through `request_match.condition`.